Accumulating session deltas for `agent.message` previews got a dedicated helper in Anthropic's Ruby SDK on 2026-07-16, the session delta accumulator, in the same version 1.56.0 release that supported MCP Tunnels. Earlier MCP support, in the form of helpers, and the then-beta cache diagnostics feature had both arrived on 2026-05-13 in Ruby SDK version 1.41.0.